**Q: I'm new to Managed Agents and using Rust. I'd like to see what's happening inside one thread of my session, and maybe post an event straight into that thread. Which calls do I use?**

Reading a thread's events is supported, but the thread accessor has no method for sending them. In the Anthropic Rust SDK, the beta accessor `client.beta().sessions().threads().events()` has two methods:

- `list(EventListParams)` calls `GET /v1/sessions/{session_id}/threads/{thread_id}/events` and returns `Page<BetaManagedAgentsSessionEvent>`.
- `stream(EventStreamParams)` returns `EventStream<BetaManagedAgentsStreamSessionThreadEvents>`.

A `send` method exists one level up, on the session's own events: `client.beta().sessions().events().send(EventSendParams)` calls `POST /v1/sessions/{session_id}/events`.